**Q: Why does Anthropic's SDLC playbook insist that Claude check its own work? We already have CI and testers.**

The concern is timing. Anthropic's AI-native SDLC playbook (August 21, 2026) notes that the signal that code works traditionally arrives late: CI minutes later, a tester days later, production weeks later. With an agent producing the code, a late signal forces a person to check all of the output, and that person becomes the bottleneck. Stage 4 of the playbook, Test, therefore holds that every session should check its own work before a human sees it. It advises always giving Claude a means of verification, such as tests, a build or a screenshot diff. The same stage also says the configuration that steers the agent should be regression-tested like the code it writes.